CLAUDE.md, the file that gives Claude a repo's conventions, commands and common mistakes at the start of every Claude Code session, has two measures in Anthropic's AI-native SDLC playbook. The leading indicator is how often Claude repeats a mistake that the file should have caught, and the playbook says corrections or changes to the file should be tracked within git history. The lagging indicator is time to first merged PR for a new member of the team, taken from PR history.